**My script assumes every `org_hipaa_full_configuration_enabled` event names a BAA version, but ours has none. Is the record broken?**

The assumption is what needs fixing, because those fields are optional. This Compliance API activity, listed by `GET /v1/compliance/activities`, records that the unified HIPAA configuration was enabled. It identifies the Business Associate Agreement (BAA) that the administrator accepted at that step with two fields: `baa_content_hash`, a SHA-256 digest in hex, and `baa_version_label`, a version label such as "2026-05-06". Both are absent when no agreement was accepted at that step, for example because Anthropic enabled the configuration. Check the activity's `reason`: the value `"enabled_by_anthropic"` tells you Anthropic turned it on, which would account for the missing BAA fields.